`workflow_run.error`, when it names a failing run, works as advance notice in Claude Managed Agents (beta). A dynamic workflow run is multi-part work that a session's agent starts and that executes in its own session threads. If such a run ends in failure, the client gets `workflow_run.error` first. After it comes `workflow_run.status_ended`, whose `result.type` is `"error"` and whose `result.error` repeats the same error. The run is over only at that second event, so a client keeps the run in its tracked set until `workflow_run.status_ended` shows up.